**Questions and Answers About Prompt Caching in the Claude API**

*What is prompt caching for?*
It makes Claude's responses faster and text generation less expensive. The Claude API feature achieves this by saving computational work from previous requests and reusing it when the same content comes in again.

*Does the cache store Claude's finished answers?*
The saved work is the preprocessing of the input message: tokenizing the prompt, creating embeddings for the tokens and adding context from surrounding text. Generating the output text is a separate, final step and is not part of that saved work.

*Doesn't Claude keep that preprocessing anyway?*
No. Without caching, Claude discards the tokenization, embeddings and context analysis after it sends each response.

*Which request fills the cache?*
The initial request writes to it. Follow-up requests that carry the same content read from it.

*How long does cached content last?*
The default is 5 minutes. That window is not fixed from the first write, because each reuse refreshes the timer.

*Is there a charge for refreshing the timer?*
No. The refresh that comes with each reuse has no extra cost.

*Can content stay cached longer between requests?*
Yes. The lifetime can optionally be extended to 1 hour. The tradeoff is that writing to the cache with the 1-hour lifetime has a higher price than writing with the 5-minute default.

*Will every request get cheaper?*
No. You pay less for the cached portions of a request, and the feature only helps when you repeatedly send the same content.